**Q: I was told Haiku can't do reasoning at all and that I need Sonnet or Opus for anything that involves thinking. Is that right?**

Not for Claude Haiku 4.5, which does support reasoning. It can think through harder problems when you enable extended thinking, the feature that lets the model reason through a problem, and give it a token budget for that thinking. The real difference from Claude Opus and Claude Sonnet is who decides how much thinking happens. Haiku 4.5 won't determine on its own how much reasoning a request needs, whereas Opus and Sonnet can. With Haiku 4.5, enabling extended thinking and setting the budget is up to you.